**Zoom RTMS status codes 0, 3, 8 and 16**

`STATUS_OK`, `STATUS_INVALID_SIGNATURE`, `STATUS_DUPLICATE_SIGNAL_REQUEST` and `STATUS_DUPLICATE_MEDIA_DATA_CONNECTION` are four of the status codes in Zoom RTMS. The Zoom plugin's RTMS troubleshooting guide lists them as follows:

| Code | Name | Description |
|---|---|---|
| 0 | STATUS_OK | Success |
| 3 | STATUS_INVALID_SIGNATURE | Invalid signature |
| 8 | STATUS_DUPLICATE_SIGNAL_REQUEST | Already connected (signaling) |
| 16 | STATUS_DUPLICATE_MEDIA_DATA_CONNECTION | Already connected (media) |

Codes 8 and 16 both indicate an existing connection and differ in which connection it is.